**Get Skill Version on Google Cloud (Anthropic managed)**

Get Skill Version from the beta Skills API is reached through `claude.googleapis.com` on Google Cloud (Anthropic managed). The URL contains the Google Cloud project, the `global` location and the workspace ID, followed by `/invoke` and the usual skills path. A gcloud access token serves as the bearer credential.

```bash
curl https://claude.googleapis.com/v1/projects/$ANTHROPIC_GOOGLE_CLOUD_PROJECT/locations/global/workspaces/$ANTHROPIC_GOOGLE_CLOUD_WORKSPACE_ID/invoke/v1/skills/$SKILL_ID/versions/$VERSION \
    -H 'anthropic-version: 2026-10-21' \
    -H "Authorization: Bearer $(gcloud auth application-default print-access-token)"
```